**Q: Metrics are always off by default on Bedrock and the other third-party providers, no exceptions. Correct?**

There is one exception for Claude Code. When a host platform sets the environment variable `CLAUDE_CODE_PROVIDER_MANAGED_BY_HOST`, usage metrics default to on for Google Cloud's Agent Platform, Amazon Bedrock, Microsoft Foundry and Claude Platform on AWS.

You can still turn them off, because they follow the standard opt-out:

```bash
export DISABLE_TELEMETRY=1
```

Error reporting and `/feedback` reports remain off by default on those four providers even when the host sets the variable. Keep in mind that `DISABLE_TELEMETRY` also disables feature-flag evaluation, which can make Remote Control unavailable.